A coding bootcamp instructor, Farid, wants to show his class how the instructions for a reviewing agent can be organized and what such an agent can be told to look for.

He can use the sample `code-quality-reviewer` agent in the AI-Assisted Agent Generation Template, part of Anthropic's plugin-dev toolkit for Claude Code plugins. Its system prompt has five parts: a role statement ("You are an expert code quality reviewer..."), "When to invoke", "Your Core Responsibilities", "Review Process" and "Output Format".

The analysis step of the review process names four areas:

```markdown
2. Analyze for:
   - Code quality (duplication, complexity, clarity)
   - Security (OWASP top 10, input validation)
   - Best practices (error handling, logging, testing)
   - Project-specific standards (from CLAUDE.md)
```

Farid can point out that the last item directs the agent to the project's own CLAUDE.md file for its standards.